**My parser treats `principal_id` on capability grant events as always being a tagged workspace ID. Is that safe?**

No. On the `org_capability_grant_added` and `org_capability_grant_removed` activities in the compliance feed (`GET /v1/compliance/activities`), `principal_id` identifies whatever the grant was added to or removed from. That can be the tagged ID of a workspace or a role, an AWS account ID, or a Google Cloud project number.

Check `principal_type` first to learn what kind of principal you have. Its values are `workspace`, `rbac_role`, `aws_account`, `google_cloud_project` and `unspecified`. More values may be added over time, so give your parser a fallback for a `principal_type` it doesn't recognize instead of treating those five as a closed list.